A hiking-trail advisor on the Claude API is about to switch prompts, and the developer who audited its eval (the scored test set) must decide which notes go at the top of the report. Anthropic's eval health checklist puts seven defects first, because each is likely to make the numbers actively misleading:

1. Infrastructure errors scored as failures.
2. "No answer" conflated with "negative".
3. Reachable ground truth, meaning the system under test can get at the answers.
4. Gold (expected) answers derived from a model under comparison.
5. A train/test split selected by score.
6. A noise floor larger than the effect sought.
7. A non-deterministic judge, a grader whose verdict varies on identical input.

The developer's notes include timed-out requests counted as wrong trail suggestions. That is the first defect on the list, so it leads the report, ahead of anything that only adds noise.